Just before a Claude Messages API stream finishes with `message_stop`, the client learns whether a safety classifier cut the response short. The news comes on the `message_delta` event: the stop reason has the value `"refusal"`, and the same event brings a `category` and an `explanation`, though both may be `null`. The stop reason is in the field `stop_reason`, and the two descriptive values are in `stop_details`.